**`view=full` and page size in memory list operations (Amazon Bedrock)**

`view=full` is the setting of the `view` query parameter that makes each `memory` or `memory_version` in a response include its `content`. It belongs to the beta memory store endpoints of the Claude API on Amazon Bedrock, where a memory is a text document in a store. The setting carries a limit for list operations: with `full`, a page returns at most 20 items. List operations use `basic` unless `full` is requested.